**Docker Desktop's Settings > Resources and a hanging Claude Code install**

**Settings > Resources** in Docker Desktop holds the memory limit to raise when a Claude Code install hangs during a build. The limit matters because build containers share the memory that is allocated to the Docker Desktop virtual machine. Open that screen, increase the memory limit, and rerun the build. This fix is for people who use Docker Desktop.